A podcast network's engineer is deploying a show-notes agent on Kubernetes. He has a database password and a Claude API key, and he isn't sure where each belongs.

The self-hosted Claude Managed Agents server takes them from three Secrets in the namespace `cma-server`. `cma-server-db` holds the database password, `cma-server-keys` holds two generated keys, and `cma-server-upstream` holds the Claude API key. With his `PG_PASSWORD` and `UPSTREAM_KEY` saved in `secrets.env` and the namespace created, he runs:

```bash
source secrets.env
ENCRYPTION_KEY=$(openssl rand -base64 32)
kubectl -n cma-server create secret generic cma-server-db --from-env-file=/dev/stdin <<EOF
PGPASSWORD=$PG_PASSWORD
EOF
kubectl -n cma-server create secret generic cma-server-keys --from-env-file=/dev/stdin <<EOF
CMA_SERVER__API_KEY=$(openssl rand -hex 32)
CMA_STORE__CREDENTIALS_ENCRYPTION_KEY=$ENCRYPTION_KEY
EOF
kubectl -n cma-server create secret generic cma-server-upstream --from-env-file=/dev/stdin <<EOF
ANTHROPIC_API_KEY=$UPSTREAM_KEY
EOF
```

The two generated values differ in format: the server's API key uses `-hex 32`, and the encryption key uses `-base64 32`.